**Q: I can list a Confluence space's permissions in v2, so I assume I POST to the same v2 path to give a group access?**

No, the documented route for granting is v1. The confluence-api skill's reference in Anthropic's claude-tag-plugins repository lists this Confluence Cloud call, which uses the space key:

```
POST /rest/api/space/{key}/permission
```

The body has this shape:

```
{"subject":{"type":"user"|"group","identifier"},"operation":{"key":"read"|"create"|...,"target":"space"|"page"|"blogpost"}}
```

The `subject` says who receives the permission: its `type` is `user` or `group`, alongside an `identifier`. The `operation` says what they may do, with a `key` such as `read` or `create` and a `target` of `space`, `page` or `blogpost`. To take a permission away again, send:

```
DELETE /rest/api/space/{key}/permission/{id}
```